**Q: We call our model through a gateway alias in Claude Code. That still defaults to high effort, right?**

Not since Claude Code 2.1.359. That release, dated January 5, 2027, changed the default effort from high to medium for model names that Claude Code doesn't recognize, and gateway aliases are one example. Foundry deployment names are another. The same change applied to Mythos Preview. Medium matches the default that current models had at the time of the release.

If you want to keep working at high effort with your alias, set the level with this command in Claude Code:

```
/effort high
```